A tabletop game designer has built a dice-probability calculator as an artifact in Claude and keeps pasting it into messages one friend at a time. She wants it on a page under her own name. A Claude profile does this: it is the page at claude.ai/u/your-username where a person shares artifacts they've made. Profiles are in beta on Ultra plans, and adding artifacts is available on Ultra plans.

She opens the artifact, clicks "Share," chooses "Anyone with the link," adds it to her profile, and follows any prompts. The calculator first goes through a safety and policy check. Most checks take a few minutes, though some take longer. Anthropic may email her if the artifact isn't added. Adding it makes the artifact public, even if her profile is private.